Getting a server-written summary from the Claude API takes one field and one beta header, and the header has the longer life of the two. The call that asks for the summary includes both of them. Afterward, any request that carries the resulting signed `compaction` block still needs the header. The header value is `compact-2026-09-04`, the field is `"compaction": {"type": "summarize"}`, and the beta feature they enable is called on-demand compaction.